Five media types can be configured together for Zoom RTMS: audio, video, screen share, transcript and chat. The partner-built Zoom plugin in Anthropic's knowledge-work-plugins repository puts all five into one object with a key per type. Four keys match the type's everyday name (`audio`, `video`, `transcript`, `chat`), while screen share settings go under `deskshare`, kept apart from the video settings. The plugin's RTMS reference calls this object `mediaParams`:

```javascript
const mediaParams = {
  audio: { content_type: 1, sample_rate: 1, channel: 1, codec: 1, data_opt: 1, send_rate: 20 },
  video: { codec: 7, resolution: 2, fps: 25, data_opt: 3 },
  deskshare: { codec: 5, resolution: 2, fps: 1 },
  transcript: { content_type: 5, src_language: 9, enable_lid: false },
  chat: { content_type: 5 }
};
```